**We're porting an app from the Claude Messages API to Managed Agents. Our current requests limit Claude to one tool per response. Which setting does that on the Managed Agents side?**

There isn't one. Parallel tool use, where Claude requests several tools in a single response, is always on in Managed Agents, which offers it in beta. Only the Messages API has an off switch. There the feature starts enabled, and you turn it off by setting `disable_parallel_tool_use: true` inside the `tool_choice` object, not as a top-level request parameter. In the Python SDK, pass this argument to `client.messages.create`:

```python
tool_choice={"type": "auto", "disable_parallel_tool_use": True}
```

With type `auto`, Claude then calls at most one tool per response and can still reply in plain text. A hard one-call limit therefore means staying on the Messages API.